Marco, an engineering lead, has a long Slack thread debugging a tricky migration and wants a different model for just this conversation, while the rest of the channel carries on as before.

Claude Tag handles this with a request typed into the thread itself, phrased however he likes:

```text
@Claude switch to Claude Opus 5.5 for the rest of this thread.
```

The change is scoped to that one thread. New threads in the channel keep starting on the same model as before. If Marco later decides every fresh conversation in the channel should begin on a different model, an in-thread switch won't do it; he would set a default model for the channel instead. Claude Tag requires a Team or Enterprise plan.